The research tool in a film-festival coverage app is called `press_archive`. Its developer is adapting Anthropic's quoting example for Claude Fable 5.1, which copies source wording without quotation marks more readily than Claude Fable 5 when summarizing, and wonders about the two bracketed lines that open the sample response:

```text
[web_search: Harbor Bridge closure Riverton Ledger]
[web_search: Harbor Bridge closure Coast Dispatch]
```

After those lines, the sample compares two newspapers' coverage in indirect speech and quotes only one short phrase, "entirely foreseeable." The bracketed lines need the developer's own tool name, so the model reads them as templated tool output and not as literal text to emit. For this app they become:

```text
[press_archive: Harbor Bridge closure Riverton Ledger]
[press_archive: Harbor Bridge closure Coast Dispatch]
```

The full example, with its user request, response and rationale, belongs in the system prompt.